One customer of a warehouse-inventory product reaches Claude through Foundry, another through Vertex, and the vendor's Java build currently lists only `anthropic-java` at version `3.24.0`. The developer wonders whether each cloud needs a different SDK that replaces the current one.

The Anthropic Java SDK handles cloud platforms with add-on artifacts. Keep `anthropic-java` and add the artifact that matches the platform beside it, at the same version:

- `anthropic-java-vertex` for Vertex
- `anthropic-java-bedrock` for Bedrock
- `anthropic-java-foundry` for Foundry
- `anthropic-java-aws` for Claude Platform on AWS
- `anthropic-java-google-cloud` (beta) for Claude Models on Google Cloud (Anthropic managed)

For these two customers, that means `anthropic-java-foundry` and `anthropic-java-vertex`, each at `3.24.0`. When `anthropic-java` moves to a new version, the platform artifacts move with it.